**Lead, fetcher and writer, plus two alternatives**

Lead, fetcher and writer are the three agents of the split design in Claude Managed Agents (beta). In one multiagent session, the lead gives tasks to a fetcher that reads the web and a writer that changes files or records. Those agents share the sandbox, files and vault credentials, so only tools and conversations are separated. The split is one of three recommended designs for an agent that reads untrusted input and also acts. The second is one narrow custom tool, which your application runs while checking its input and holding the credential. The third sets `always_ask` on the powerful tool, so a person approves each call.